To get an LLM completion from a client, an MCP (Model Context Protocol) server calls `sampling/createMessage`. In the schema that call is `CreateMessageRequest`, with parameters typed `CreateMessageRequestParams`. The outcome is a `CreateMessageResult`, wrapped for JSON-RPC as `CreateMessageResultResponse`. Each conversation message is a `SamplingMessage`, and the union of content blocks for those messages is `SamplingMessageContentBlock`. All six are among the Sampling types that SEP-2577, the Final proposal created 2026-04-14, annotates as `@deprecated` while leaving them defined until the feature is removed.